A platform engineer at a logistics firm keeps a hand-edited spreadsheet that maps each skill to the package that delivered it, and the sheet goes stale whenever a team ships an update.

Get Skill Usage in the Claude API (`GET /v1/organizations/analytics/skills`) already carries that link. Every row has a `plugin_id` field: the ID of the plugin that the skill came from, in the form the Plugins API returns it. He can match usage rows to his Plugins API records on that ID and stop maintaining those mappings by hand.

His join must tolerate missing values. `plugin_id` is null when the plugin isn't known, and it is also null for Anthropic's plugins, so a null doesn't prove that a skill came from no plugin. The endpoint is available to organizations on a Claude Enterprise plan and requires an API key with the `read:analytics` scope.